Giving a clinic client a substantive update on status is treated as a different task from routine correspondence in the legal-clinic plugin of Anthropic's claude-for-legal repository. The deprecated `plain-language-letters` skill redirects that substantive work away from itself, while appointment confirmations and similar routine letters go to `/client-letter`. Its stated destination for substantive updates is the client-facing mode of the skill in `skills/status/`, invoked by typing `/status client`.